At 9 a.m. a developer on a landscaping-quote app wants to start the AWS application for a no-retention offer, but the admin with authority to accept Anthropic's terms is in meetings until noon.

Waiting is the better plan, because the Amazon Bedrock setup for zero data retention (ZDR) for end customers has two clocks. After AWS opens the Anthropic Verification Portal, an admin who can accept the terms has 10 minutes to link the AWS account in that browser. If the 10 minutes run out, you request access in AWS again.

Since the admin is a different person here, the developer uses the AWS CLI, which yields an application token to put in a portal link and send as a secret. That link works for an hour, so one generated at 9 a.m. would no longer work at noon. Request access when the admin is ready.